`webinar:read` and `webinar:read:admin` are two Zoom classic OAuth scopes, the named permissions that tie an app to particular Zoom APIs. The classic scopes reference in the oauth skill of the partner-built Zoom plugin, part of Anthropic's knowledge-work-plugins repository, describes `webinar:read` as "View your webinars" and `webinar:read:admin` as "View all user Webinars". Although the descriptions differ in whose webinars they mention, each scope is listed with the same 19 associated APIs, among them List webinars and Get a webinar.